**Planning brief: a library that must run wherever customers host Claude**

A small vendor sells a library that answers product questions with Claude and keeps the answers tied to each customer's own websites. Customers reach Claude through different platforms, so the vendor needs one way of limiting the `web_search` and `web_fetch` tools that works for all of them.

The Messages API meets that need. Its web domain restrictions are Available, for all models, on each of these:

- the Claude API
- Claude Platform on AWS
- Claude Models on Google Cloud (Anthropic managed)
- Claude Models on Google Cloud (Google managed)
- Microsoft Foundry

In practice the library builds each request and adds a field to the web tool itself. It uses `allowed_domains` when a customer wants the tool confined to named hosts, and `blocked_domains` when a customer wants certain hosts excluded. A customer's setting becomes a fragment like this on the `web_search` or `web_fetch` tool:

```json
"allowed_domains": ["support.example.com"]
```

The customers on Microsoft Foundry settle the choice. On that platform the Messages API is the sole API listed for web domain restrictions. The feature is Available there and covers every model, so these customers are served by the same request-level approach as everyone else, while a library built only on Managed Agents would have no listed route for them.

Status points the same way. Managed Agents offers web domain restrictions in Beta, whereas the Messages API offers them as Available. The vendor therefore ships the Messages API path first and treats a Managed Agents version as a later addition for platforms that list it.